**Briefing for project leads: Harvest in Claude**

*What it is.* The Claude marketplace lists a Harvest plugin for tracking time and for reviewing Harvest projects, budgets and invoices from inside Claude.

*Project and task tools.* Eight of the plugin's listed tools concern projects and tasks. Two are creation tools, `create_project` and `create_task`. Two name a project as their target: `add_task_to_project` and `assign_user_to_project`. The remaining four are `get_project_budget`, `list_projects`, `list_tasks` and `list_project_assignments`.

*Whose access applies.* The plugin operates as the person who is signed in. What it can see and what it can change are both limited to what that person's Harvest role and permissions allow. For a team, this means that one member cannot use the plugin to read another member's time. It also means that a money figure hidden by a member's role stays unreadable to that member when they work through Claude.

*How to treat financial summaries.* When the plugin supports a financial summary, that summary rests on the invoice line items (the individual entries on invoices) returned by Harvest. The plugin's listing states that these summaries "are not an authoritative statement of project profitability." A lead who asks Claude to summarize a project's finances receives a result drawn from those invoice entries and should keep that stated limit in mind when reporting on it.